**Decision guide: tool runner or manual agentic loop for a Claude API agent**

An agent with custom tools on the Claude Messages API needs a loop that sends requests, runs tools and returns results. The SDK tool runner (beta) provides one, and it is the default. A manual agentic loop is one you write. Work through these questions.

**Does a person approve calls, do you need custom logging, or do tools run conditionally?** Write the manual loop, which is the recommended choice for all three.

**Do you only want to catch tool errors or alter results before Claude sees them?** Stay with the runner. It covers error interception and result modification.

**Do you use async tools?** These are slow calls answered right away with `status: "running"`. The runner has no support for them, so a manual loop is required. It must keep going past `end_turn` while any call is still running, in order to deliver that call's result.

**Do you need control the runner doesn't expose?** A custom transport, a request shape the SDK cannot build, or per-token streaming on an SDK whose runner lacks it all point to the manual loop. So do a wish to avoid the beta dependency and control flow that doesn't fit per-turn hooks, such as doing unrelated work in the middle of the loop.

**Are you avoiding Zod or Pydantic?** That is no reason to leave. TypeScript's `betaTool()` and Python's `@beta_tool` take raw JSON Schema, and the other SDKs work with plain structs, maps or classes.

**Are you worried about finding the last turn?** The runner's iteration finishes once Claude makes no more tool calls, and the final response is the last message it yielded.